One afternoon is all that a pottery studio's developer has for moving a glaze-recipe chat from Claude Sonnet 5.5 (`claude-sonnet-5-5`) to Claude Sonnet 5.6 (`claude-sonnet-5-6`) on the Messages API. Claude Sonnet 5.5 is the starting model with the fewest steps, and the price per token stays the same.

Thinking can't be disabled on Claude Sonnet 5.6, which accepts only adaptive thinking, where the model determines when and how much to think. A request that turns it off returns a 400 `invalid_request_error`:

```text
"thinking.type.between_tools" is not supported for this model. Use "thinking.type.adaptive" and to minimize thinking, set "output_config.effort" to "low".
```

Edits to earlier turns return errors by default, so when the chat sends thinking blocks back, everything before them must stay unchanged. Default effort, the parameter that controls how much the model thinks, also drops from `high` to `medium`.